**Exercise: splitting a budget of runs between cases and reps in a Claude eval**

*Problem.* A developer plans to hill-climb on a Claude-powered summarizer: edit the prompt in rounds and keep the edits that raise an eval's pass rate. She would ship a change that gains 12 points. Her draft eval has 25 cases, each run twice. Is that enough, and if not, what are her options?

*Method.* A pass rate carries a noise floor, the size of swing expected from chance. It scales as roughly `1/sqrt(n·reps)`, with `n` cases and `reps` repetitions per case.

```python
from math import sqrt

def noise_points(n, reps):
    return 100 / sqrt(n * reps)

for n, reps in [(25, 2), (25, 4), (50, 2), (50, 4)]:
    print(n, reps, round(noise_points(n, reps)))
```

| cases | reps | approximate noise |
|---|---|---|
| 25 | 2 | ±14 points |
| 25 | 4 | ±10 points |
| 50 | 2 | ±10 points |
| 50 | 4 | ±7 points |

*Answer.* The draft is comfortable to review, yet its ±14 points of noise exceed the 12-point gain she cares about. Reviewability alone would have passed this design; setting the noise figure next to the target improvement exposes the gap.

Two routes lead to better resolution. She can grow the set to fifty or more inputs and set aside a random held-out slice, or she can keep fewer inputs and run more reps. The middle rows show that doubling either factor lowers the estimate by the same amount.

*Timing.* She should settle cases and reps together before the first round. The costly alternative is to pay for several rounds and then learn that the eval was too coarse to detect the win.